**Code Review from Claude is running for us now. What knobs do I have, and which ones affect the bill?**

There are two settings, and both influence spend. One is the review level, which controls how thorough each review is; you pick a default level for your Claude organization. The other is when reviews run, which you can set for an individual repository or for an entire GitHub organization. Raising the review level costs more, and so does having reviews run more often. An Owner or Claude Ship admin makes both choices on claude.ai in Organization settings > Claude Ship, so you need one of those kinds of access to adjust them.